A Compliance API 503 is normally transient and retried with exponential backoff, but four kinds are exceptions:

* A small set of local session 503s, which depend on an organization's settings or encryption key rather than on load.
* A 503 whose `error.details.error_code` is `deletion_not_run` and that carries `x-should-retry: false`.
* A 503 whose code is `organization_data_location_unknown`.
* A Security posture 503, which can keep recurring for one organization.